A backend engineer building a grant-budget calculator for nonprofits copies request settings from a colleague's older project. Among them is an opt-in header carrying the value `code-execution-2025-05-22`, and she wonders whether her new service must send it before Claude can run calculations in a sandbox.

It isn't needed. That beta header went with `code_execution_20250522`, the legacy Python-only version of the Claude API's code execution tool. The current versions, `code_execution_20250825` and later, require no beta header, so listing the tool in the request is enough. With the Python SDK:

```python
import anthropic

client = anthropic.Anthropic()

response = client.messages.create(
    model="claude-opus-5-6",
    max_tokens=4096,
    messages=[{"role": "user", "content": "Split 84000 across 4 quarters with 5% growth per quarter"}],
    tools=[{"type": "code_execution_20250825", "name": "code_execution"}],
)
```

She should also leave behind the colleague's response parser if it looks for `code_execution_result` blocks, which belong to the legacy version.